**Logged in on a borrowed laptop**

Sam, a sales rep, used Claude on a borrowed laptop at a trade show and later told IT that he had ended that login. Yuki, the administrator, would like to see a record of it without asking him for screenshots.

The Compliance API provides one. The activity type `session_revoked` records that a user revoked a specific session. It is returned by `GET /v1/compliance/activities`, the paginated feed of compliance activities for the authenticated tenant, and Yuki can ask for only this type:

```
GET /v1/compliance/activities?activity_types[]=session_revoked
```

The returned activity has an `actor` field and may include `id`, `created_at`, `organization_id` and `organization_uuid`. The similarly named `session_share_revoked` is a different event, which records that a session share was revoked.